Crop-advice agents at an agritech firm run on self-hosted Claude Managed Agents under Docker Compose. The developer who maintains the stack usually passes every option as an environment variable, and now wants to tune the feature that reviews agent sessions for risky acts.

That feature is risk detection, and it has three settings: `risk_detection.serve`, `risk_detection.retention_age` and `console.timezone`. Their variable names are `CMA_RISK_DETECTION__SERVE`, `CMA_RISK_DETECTION__RETENTION_AGE` and `CMA_CONSOLE__TIMEZONE`, but on Docker Compose and Kubernetes they belong in the server's settings file instead. Every dot in a key becomes one nesting level, and a key joins a section of the same name if the file already has one:

```yaml
console:
  timezone: America/Chicago
```

On Kubernetes, the same lines sit under `config` inside the existing `server` block:

```yaml
server:
  config:
    console:
      timezone: America/Chicago
```

After editing any of these settings, apply the change.